**Do I only need to edit YAML when leaving 0.15.0, or `.env` as well?**

*Self-hosted Claude Managed Agents on Docker Compose, with an extra Compose file and some mounts of our own.*

Check the new `.env`, `compose.config.yaml`, and your Compose files. Coming from 0.15.0 or earlier, the Compose files move one level down into `compose` and paths inside containers change. Unless you make these four changes, the server can't find your files:

1. Relative paths in your own Compose files: `./bin` becomes `../bin`, for example.
2. The server's service in your own Compose files: `cma-onprem` becomes `cma-server`.
3. Container paths: `/etc/cma-onprem/` becomes `/etc/cma-server/`.
4. Container paths: `/run/cma-onprem/` becomes `/run/cma-server/`.

In `volumes:` lines, don't rename the host path before the first colon, or Docker mounts an empty directory.